AskUserQuestion Previews is a branding assistant demo in Anthropic's `anthropics/claude-agent-sdk-demos` repository. It uses the Claude Agent SDK and renders the options of an AskUserQuestion prompt as visual HTML preview cards instead of plain text labels. To get this, the demo opts in to the following setting, so that each option includes a styled HTML mockup:

```
previewFormat: "html"
```

The demo is intended for local development only and should not be deployed to production or used at scale.